**Does bedrock-runtime have looser image rules than Amazon Bedrock?**

*I see Claude vision offered on "Amazon Bedrock" and on "Amazon Bedrock (bedrock-runtime)". Hoping one of them takes bigger images or URLs.*

Neither does. Claude vision is stable on both, and they share the same three restrictions:

1. **Source type:** images must be base64-encoded and embedded in the request. URL references and Files API `file_id` references are not available.
2. **Per-image size:** the limit is 5 MB, and it applies to the base64-encoded image.
3. **Total request size:** both have a lower limit on the request as a whole.

Switching between the two therefore changes nothing about how you supply images. When you validate sizes in your code, measure the encoded data, and consider the whole request as well as each individual image.